**Q: Seasonal sale or restock email: which skill in Email Design & Copy - Automations.app?**

That would be `design-promo-email`, the promotional skill in the Email Design & Copy - Automations.app plugin in the Claude marketplace. It builds branded HTML for ecommerce sales, product launches, seasonal campaigns, discounts, restocks or product announcements, which includes both of your cases. According to the plugin's listing, the emails it builds come "with accurate offers, product imagery, and clear calls to action." A call to action is the prompt, often a button or link, that tells the reader what to do next.